**Anthropic already approved us for Enterprise Frontier Safeguards on a few workspaces, so why does creating another one with our bucket attached return `grant_required`?**

An approval for specific workspaces doesn't extend to a new one. When an Admin API Create Workspace request with a customer-owned Amazon S3 bucket returns `grant_required`, the workspace isn't created. The way forward in Enterprise Frontier Safeguards (EFS, in beta) depends on your retention arrangement.

If your organization has Legacy Zero Data Retention (ZDR), contact your Anthropic account team.

Without Legacy ZDR, take three steps. Create the workspace with no bucket, ask your account team to have that workspace approved, and then attach your bucket to it.